Read-only install paths and permission errors can block an attempt to edit a skill where it is installed. To avoid them, Claude makes its changes in a writeable copy at `/tmp/skill-name/` and builds the package from that copy. Manual packaging follows a similar route, starting in `/tmp/` and moving to the output directory afterwards, as writing there directly may fail. These steps are part of the guidance on updating existing skills in skill-creator, a skill in the anthropics/claude-plugins-official repository.